**Paying to process one message instead of the whole history**

Inserting a new entry into `tools` at turn forty invalidates the prompt cache for the entire Claude Messages API conversation, since `tools` sits first in the cached prefix. Appending the same tool in a system message leaves all forty turns and the array exactly as sent, so only that message counts as new input. Expect a single full cache miss on the first such tool if nothing in `tools` is non-deferred. The beta mechanism, turned on by the `inline-tools-2026-09-15` header, is a `tool_addition` block carrying a `tool_definition`.